**Walkthrough: authenticating a one-person Python script to the Claude API**

Suppose you have a Python script that drafts commit summaries with Claude, and nobody but you will run it.

**1. Confirm that a key is the right method.** Claude Platform offers ways to authenticate without one. Keys suit tools that need a key and servers where no identity provider is available.

**2. Pick the right family of key.** Calling Claude takes a Developer API key, a secret that travels with every request. An Admin API key serves another purpose, which is managing an organization.

**3. Link the key to yourself.** In the Claude Console, set **Linked account** to your own account to get a personal key, the type meant for tools that only you run. It acts as you and carries your roles. By contrast, a service account key acts as its service account, and a legacy workspace key acts as no one. Your key works in one workspace or in those workspaces where your role allows API use. Scope it to one workspace for this script.

**4. Hand the key to the Python SDK.** Set the `ANTHROPIC_API_KEY` environment variable, and keep the key out of source control:

```python
client = Anthropic()  # reads ANTHROPIC_API_KEY
# Or pass a key that you load from a secrets manager:
# client = Anthropic(api_key=key_from_your_secrets_manager)
```

**5. Recognize expiry.** If the script later fails with a 401 `authentication_error`, check whether the key has passed its expiration, which is one cause of that error. Nothing turns an expired key on again, and deletion is the sole remaining action for it. Create a replacement and update `ANTHROPIC_API_KEY`.